Among the guardrails of `/law-student:customize`, in the law-student plugin of Anthropic's claude-for-legal repository, are two about handling edits. One tells Claude to flag the tension when a change would leave the study profile internally inconsistent; the skill's example is a "summary-first" learning style combined with a "maximum pushback" Socratic setting. The other is "One change at a time," which means Claude does not re-ask the whole interview.